When a customer types "move my haircut to Thursday at three," a salon scheduling app lets Claude call a rescheduling function, and a bit of glue code picks the date and stylist out of the arguments. That glue was written against Claude Opus 4.1 and hasn't been touched since.

The arguments that the model passes in a tool call are the tool input. Code written for Claude Opus 4.5 or Claude Opus 4.1 should have the way it reads tool input checked before it runs on Claude Opus 5.6. The migration checklist attaches this step to those two starting models only.

In practice, the developer finds every place that reads tool input in the Messages API code, points a development environment at `claude-opus-5-6`, and confirms that the dates and names arrive as expected. Production traffic switches after that test.